Async tools, meaning the wait tool or tool results with `status: "running"` on the Claude API's `/v1/messages` endpoint, are eligible for zero data retention (Legacy ZDR and the beta EFS ZDR) but not for HIPAA readiness. Their storage footprint depends on how the conversation is sent. Used without a message thread, they add no storage of their own. Used on a message thread (`thread`), which is not ZDR eligible, the thread's retention governs the entire conversation, including calls that are still running.